`thread_limit_error` is the `result.error.type` value that ends a dynamic workflow run in Claude Managed Agents (beta) when the run goes over the server's limit on threads. A thread is a context-isolated event stream in which one agent works. The limit is 1,000 threads, counted over the whole life of the run and not at a single moment. It is not a hard ceiling, since the number of a run's threads might still pass 1,000.